Tomás maintains a customer service bot in which one agent passes requests to specialists. He wants to see what a first step toward a single agent looks like on paper, including the unfinished parts.

The support-desk example plan in Anthropic's single-agent-loop-kit repository, from an audit dated 2026-10-08, shows one. Its first worklist item, variant `v1`, was to fold the `returns` subagent into the main agent as a skill plus tools. In the same change the router, which saw every request and already wrote the final reply, became the main agent. The variant was compared with `baseline`, the system as it started.

The line also recorded two things still outstanding. The with/without-skill check had not yet been run, and the returns subagent code had not yet been deleted. The item's measured result was removed from the plan after the run.